**Runbook with gates: from corrected records to normal service on a two-environment cluster**

This runbook covers the last stretch of a database restore of self-hosted Claude Managed Agents on Kubernetes. It assumes that the old release's server is running on the restored database and that later changes have been redone. Each gate must be met before the next step.

**Gate 1: wanted workspace files are copied and stopped workers are started again.** From the old archive's top directory, deploy the sandbox chart once for each environment, with that environment's release name, namespace, and sandbox values file. The second line uses example names:

```bash
helm upgrade cma kubernetes/chart --namespace cma -f cma-values.yaml --wait
helm upgrade cma-batch kubernetes/chart --namespace cma-batch -f cma-batch-values.yaml --wait
```

The deployment restarts the dispatcher. It also permanently deletes `/workspace` files of sessions created since the backup, even when idle cleanup is off.

**Gate 2: an agent can run a command.** Start a session and ask for one. Clients come back only when the command runs. If it doesn't, leave them stopped and troubleshoot.

**Gate 3: temporary measures are reviewed.** Check when idle cleanup can safely be switched back on. If scheduled deployments were paused, ask the people who created them to unpause those that they still want.

**Gate 4: nobody needs the records written between the backup and the restore.** Those records remain in the `_upgraded` database, and deleting it is permanent. Without certainty, keep it. With certainty, connect to the `postgres` database as a database administrator:

```sql
DROP DATABASE <database>_upgraded;
```

The Docker Compose counterpart of this last step runs in the old Compose directory:

```bash
docker compose exec -T postgres sh -c 'psql -U "$POSTGRES_USER" -d postgres -c "DROP DATABASE ${POSTGRES_DB}_upgraded"'
```